**Turn-scoped reminders stay in `messages`**

A turn-scoped reminder on the Claude API is a system message with `"clear_at": "next_user_message"` that asks a quiet agent for an update. Its instruction lasts until the next user message, but the application does not remove the entry. In the beta quiet-agent reminder pattern, each reminder remains in the `messages` array. As a result, the prompt cache keeps matching and later thinking blocks stay valid.